Kwame is the only developer at a small insurance brokerage. Clients complain about waiting on hold, so he wants the firm's Android app to let them arrange for an agent to call back later. He needs to know which credential to set up with and how to open the screen.

The Zoom Contact Center Android SDK has a scheduled callback channel. The Zoom plugin's lifecycle guide, in Anthropic's knowledge-work-plugins GitHub repository, gives two steps for it: initialize with `apiKey`, then call `fetchUI()`.

The credential matters because a `ZoomCCItem`, the object passed to `service.init(item)`, is built with either `entryId` or `apiKey`. For scheduled callback, the guide names `apiKey`. Kwame can also note that the guide lists `login()` before `fetchUI()` for Chat and ZVA channels, while its scheduled callback steps contain no such call.